`PermissionResultDeny` is the dataclass in the Python Agent SDK that a `can_use_tool` permission callback returns when a tool call should be refused. It has three fields, each with a default. `behavior` must be `"deny"` and already holds that value. `message` is a string that explains why the tool was denied, and it is empty by default. `interrupt` is a boolean that says whether to interrupt the current execution, and it defaults to `False`.

```python
@dataclass
class PermissionResultDeny:
    behavior: Literal["deny"] = "deny"
    message: str = ""
    interrupt: bool = False
```